The speed-to-lead skill in Anthropic's Small Business plugin includes the sorting rule "Urgency beats fit for routing." It separates two jobs: fit with the owner's criteria determines what the reply says, and urgency determines how fast a human sees the inquiry. The skill's example is a marginal-fit inquiry reading "our unit failed and we open tomorrow," which is sorted as Hot, the bucket that routes to a human now.